"Zoom for developers" is a Zoom role that lets someone who is neither account owner nor admin build a Zoom Team Chat app. The Environment Setup guide in the Zoom plugin's team-chat skill (Anthropic's knowledge-work-plugins repository) lists it among its prerequisites, alongside a Zoom account. A user lacking owner or admin privileges asks an admin to enable it. The setting is at User Management → Roles → Role Settings → Advanced features, where the View and Edit checkboxes for Zoom for developers are both enabled.